A project deadline that shifts to September, mentioned in passing, is known in the user's next conversation with no "remember this" instruction needed. That happens because topics are now saved as the chat goes along, replacing the approach of summarizing each conversation once it had ended. Anthropic announced this change to Claude's memory on August 25, 2026, and users keep the ability to pause it or reset it whenever they choose.